A board game publisher generates rulebook drafts with Claude Opus 5.5 on Amazon Bedrock. The upgrade to Claude Opus 5.6 looks trivial to its developer: prices are the same, and the settings for thinking and tool choice carry over. She pencils in a quick model swap.

One prerequisite still applies. Claude Opus 5.6 has a data retention requirement, and two groups must meet it when they migrate: those who have ZDR (zero data retention) and those who use a cloud platform. The publisher falls in the second group because it calls the model through Bedrock.

The starting model makes no difference here. A move from Claude Opus 4.1, Claude Sonnet 5.6, or Claude Opus 5.5 carries the same obligation. For Claude Opus 5.5 users in particular, the retention requirement is one of two things to check first, along with whether the code edits earlier turns.